Two groups at a retailer use the same bootstrap server, the HTTPS endpoint that returns each user's Claude Desktop configuration. Head-office laptops take new settings silently, while contractors get an approval dialog. Sofia, the endpoint administrator, suspects a server bug.

The difference comes from how `bootstrapUrl` reached each device. When it arrives through machine-scoped device management, Claude Desktop by default trusts the delivered values without prompting, because the admin already made a device-level decision. Machine-scoped means `HKLM` policy on Windows, a configuration profile on macOS, or `/etc/claude-desktop` on Linux.

When `bootstrapUrl` is read from a local configuration file or from user-scope registry policy, the consent dialog is shown by default. Sofia's contractors imported a local file, which explains their prompt. She can deploy `bootstrapUrl` by a machine-scoped route, or override the default with the `trustBootstrapDelivery` key.